While you are still exploring a problem or making a decision in Claude Code, the piece of work to delegate is the check. Custom verification skills are the means, for instance a SKILL.md file that encodes your manual checking steps so Claude can verify more of its own work. Delba de Oliveira and Michael Segner summarize this pattern as the turn-based loop in their June 30, 2026 article, "Loop engineering: Getting started with loops."